A shared upload helper at a podcast transcription service builds JSON by gluing string fragments together and sets its own encryption option on each object. A developer wants to reuse it to send investigation findings to Anthropic.

The helper needs checking against the format rules for a Safety Case response file in Enterprise Frontier Safeguards (beta), the file that reports what a team found about flagged messages. The file must be plain JSON of at most 256 kB, with no key twice, which string concatenation can easily produce. It must use the bucket's default encryption, so the helper shouldn't override that.

It also can't have a byte order mark. Windows PowerShell 5.1 adds one, which makes the file invalid, and Anthropic then treats it as no response. Anthropic doesn't report invalid files, so test for these problems before uploading.